**Q: Once I have a self-hosted work item in Rust, which calls acknowledge it, send a heartbeat for it, or stop it?**

The Anthropic Rust SDK has a beta method for each action on `client.beta().environments().work()`. All three send a `POST` to a path that names both the environment and the work item:

```text
ack(WorkAckParams)
  POST /v1/environments/{environment_id}/work/{work_id}/ack
  -> BetaSelfHostedWork
heartbeat(WorkHeartbeatParams)
  POST /v1/environments/{environment_id}/work/{work_id}/heartbeat
  -> BetaSelfHostedWorkHeartbeatResponse
stop(WorkStopParams)
  POST /v1/environments/{environment_id}/work/{work_id}/stop
  -> BetaSelfHostedWork
```

Awaiting `ack` or `stop` returns the work item as a `BetaSelfHostedWork`. The `heartbeat` call is the exception, since it returns its own type, `BetaSelfHostedWorkHeartbeatResponse`.